**Why a deleted WSL conversation is still on the device**

After automatic cleanup in Claude Desktop on third-party (3P) removes a WSL Code session, the conversation remains on the same computer, inside the WSL distribution, as a Claude Code transcript. SSH hosts are treated alike: their project files, worktrees, and transcripts are untouched. Claude Code doesn't age these transcripts out unless a limit is configured. What the app removes is the session and its own on-device copy of the conversation. That scope applies to deletions enabled by `codeSessionRetentionIncludeSshAndWsl`, the key for SSH and WSL retention in version 18.19841.0 or later.